**`view` on a directory in the memory tool**

The `view` command of the Claude API memory tool, given a directory path, should return a header and then one line per item. In the recommended format, your handler lists entries up to 2 levels deep and prints human-readable sizes such as `5.5K` or `1.2M`, with a tab between size and path. Hidden items (files starting with `.`) and `node_modules` are left out.

```text
Here're the files and directories up to 2 levels deep in {path}, excluding hidden items and node_modules:
{size}\t{path}
{size}\t{path}/{filename1}
{size}\t{path}/{filename2}
```